**Troubleshooting: Set Up Slack Channel for Claude Tag returned an error**

*Applies to:* `POST /v1/organizations/claude_tag/slack_channels`, the beta Claude API endpoint that sets a Slack channel up for Claude Tag.

*First check.* Open the response body and read `error.details.error_code`. That value distinguishes the endpoint's own errors, several of which share an HTTP status. The general HTTP errors of the Claude API are possible here too.

An error does not always mean that nothing happened. The call sets the channel up and then applies `settings` as a second step, so some failures leave a channel behind.

| Status | `error_code` | What happened |
|---|---|---|
| 400 | `slack_channel_set_up_settings_refused` | The request set the channel up, then `settings` was refused. The channel remains set up with every setting unset. |
| 404 | `environment_not_found` | `settings.environment_id` names no Environment within the organization's reach. |
| 404 | `slack_channel_set_up_environment_not_found` | The Environment problem is the same, but the request had set the channel up by then. The channel remains, with every setting unset. |
| 409 | `slack_channel_set_up_settings_conflict` | The request set the channel up, and something else then changed or removed it. Nothing of `settings` was stored. |

*A 403 response.* The endpoint lists four codes under this status: `organization_level_scoped_api_key_required`, `api_key_scope_missing`, `compliance_configuration_restricted` and `claude_tag_writes_not_enabled`. Log the exact code, since the status alone does not say which one applies.

*A 404 unrelated to the Environment.* Before a channel is set up, Claude's Slack app confirms with Slack that the channel is in the workspace, is not archived and is visible to the app. A channel that fails this confirmation also returns 404.